A Go service at a real-estate platform knows each listing team's channel only by the workspace and channel identifiers that Slack assigns. To fetch Claude's settings, it pages through every registered channel and compares IDs in a loop.

Filtering a list does this directly in the Claude Tag API, a beta for Claude Enterprise organizations only. List Slack Workspaces takes `slack_workspace_id`. List Slack Channels takes `slack_workspace_id`, which is required, and `slack_channel_id`. The result carries the API's own ID: `slws_` for a workspace, `slch_` for a channel.

SDK spelling varies by language:

| SDK | Workspace | Channel |
| --- | --- | --- |
| Go, C# | `SlackWorkspaceID` | `SlackChannelID` |
| Java | `slackWorkspaceId` | `slackChannelId` |
| PHP | `slackWorkspaceID` | `slackChannelID` |

The Go service sets `SlackWorkspaceID` and `SlackChannelID` on List Slack Channels. A channel ID alone isn't enough, because the workspace parameter is required.